Diego's team ships a Model Context Protocol (MCP) SDK. This morning he ran the newest tests from the conformance repository's main branch, saw fresh failures and feared that the SDK's ranking had dropped overnight.

It has not. Under SEP-2484 (created 2026-03-27, status Final), tier assessments for SEP-1730 (SDK Tiering) run against a pinned conformance release version, not the tip of the conformance repository. Checks added to a SEP's scenario after the SEP is `Final`, whether extra edge cases or coverage of previously excluded requirements, land on the main branch. They affect tier percentages only when the next tiering assessment adopts a newer conformance release. Diego therefore has a stable target between tiering waves, and the new failures show what may count once a later assessment adopts a release that includes those checks.